# Reading a Latency Report From a Search That Ended Early

When you receive the report of a measured latency search (a staged, eval-based comparison of speed changes for a Claude API workload), two questions tell you how far to trust it: why the search ended, and how its numbers are labeled.

## Why it ended

| Ending | Meaning |
|---|---|
| Plan done | Each planned lever has a measurement, and the sweep of model, effort and thinking and the combinations of other changes have run |
| Target met | A present user is told and asked whether to continue, with "stop here" recommended; an unattended search stops searching |
| Reserve reached | Budget or time is down to the amount held back |
| User stopped it | Billing ended and the report shows what stood |

## What the labels say

A *full pass* runs configurations over the whole eval, less any tasks set aside. The search names two results, and two labels warn of thin evidence:

- **Provisional** applies to a result that has fewer than three full passes.
- **Indicative** applies to some other configuration that was left at a single pass.

A third marker can appear beneath a result, where each kept change's *share* is listed. A share is normally obtained by removing that one change and measuring how seconds, quality and cost per task move. If the search ended before the removal happened, the change's own measured ratio is shown in its place and labeled accordingly.

For example, a user who stops a search after one result's second full pass should expect that result to read "provisional", with labeled ratios for any changes not yet removed. Those gaps are left as they are, since nothing more is billed just to complete the report.